**Longtime vim user here, and my fingers keep reaching for modal editing in the Claude Code prompt. Any way to get it?**

Set `editorMode` to `"vim"`. That key picks the key binding mode for Claude Code's input prompt, and the vim value brings vim-style editing with three modes: NORMAL, INSERT, and VISUAL.

```json
{
  "editorMode": "vim"
}
```

The only other value is `"normal"`, which gives standard key bindings and is what you have by default. You can place the key in any settings file: user, project, local, or managed. To skip editing JSON, open `/config` and change **Editor mode**; Claude Code then saves your choice to user settings in `~/.claude/settings.json`.